**Worked example: reviewing stacked branches across two repositories**

A developer has a Claude Code session open on a branch that is stacked on two other branches, each with its own pull request. She has also brought a second repository into the session with `/add-dir`. Three features released the week of December 14–18, 2026 apply to her day.

She starts by inspecting what has changed:

```
/diff
```

The view shows two tabs, because `/diff` gives every repository in the session its own tab, including the one added with `/add-dir`. Had she started the session in a folder containing several repositories, `/diff` would work there as well.

Next she reviews the stack:

```
/code-review --stack
```

A single run covers her branch along with the two branches beneath it, and the findings come back grouped by branch. To have them posted, she adds a flag:

```
/code-review --stack --comment
```

With `--comment`, every finding is sent to the pull request of the branch it belongs to, so a problem found in the bottom branch lands on that branch's pull request.

Later, her team takes up one finding in a Slack thread where Claude Tag is available. She mentions Claude there and includes a command with a level:

```
!effort xhigh
```

`!effort` followed by a level sets how hard Claude works in that Slack thread, and `xhigh` is one such level.